**What stays the same for MCP proposal authors after the release cycle change**

Authors of Model Context Protocol (MCP) proposals still work through canonical upstream pull requests, still get numbers based on those pull requests, still have statuses managed by a sponsor, and still meet the existing finalization requirements. What changes are the parts of SEP-1850 covering sponsorship and scheduling. SEPs with Final status are left intact as historical records, and the new rules go into current contributor guidance. The proposal making these updates is SEP-3398, accepted 2026-10-14.